Kenji, a hardware startup founder, is on his fourth round of tweaks to one part of a long PRD. He doesn't want the whole document pasted into the chat each time he changes a sentence.

The Iterative Refinement step of Anthropic's doc-coauthoring skill rules that out. The skill, a set of instructions for writing documents with Claude in the anthropics/skills GitHub repository, tells Claude to make edits with `str_replace` as feedback arrives and never to reprint the whole doc.

What Kenji receives after a change depends on the setup. When the document is an artifact, Claude provides the artifact link after each edit. When it is a file, Claude just confirms that the edits are complete. The skill tells Claude to continue iterating until the user is satisfied with that section, so Kenji can keep sending changes until he is content with it.